**A week of sign-ins with the `ant` CLI, traced step by step**

Priya belongs to two Claude Console organizations and calls the Claude API with `ant`, the Claude Platform command-line tool. The tool keeps each sign-in under a profile.

**Monday.** She runs `ant auth login` without naming a profile, so the command uses the active profile. Nothing else has been activated yet, which means `default`. As this is the profile's first sign-in, the browser asks for an organization and then a workspace, and her token is scoped to that workspace alone. The CLI writes `credentials/default.json` and creates `configs/default.json`.

**Wednesday.** She signs in again the same way. The `default` profile has kept Monday's organization and workspace, so she lands in the same place.

**Thursday.** A task lives in her other organization, so she signs in under a new profile:

```bash
ant auth login --profile research
ant profile list
```

The `research` profile did not exist, so the sign-in creates it, along with `credentials/research.json` and `configs/research.json`. The list shows the asterisk beside `research`, because a sign-in that names a profile makes it active. Naming it through the `ANTHROPIC_PROFILE` environment variable would have had the same effect. Commands that name no profile now use `research`. Her alternative was to change the organization and workspace of `default` and sign in again.

**Friday.** She works on a remote host with no local browser:

```bash
ant auth login --no-browser
```

The CLI prints the authorize URL, and she pastes the returned code into the terminal. Passing `--workspace-id wrkspc_01...` to a sign-in selects the workspace directly and skips the picker.